A health policy student is trying to work out what kind of problem justifies bringing in AI. Kristy Crabtree of the International Rescue Committee (IRC) gave her reasoning to Anthropic when asked why frontline health data felt like the right problem for the IRC's Claude pilot in Burkina Faso.

The IRC wants data to drive its decisions, she said, yet there are significant barriers to using it. The data is unique to each facility, it could change at any moment, and the challenge is large: by her figure, close to 23,000 healthcare facilities in sub-Saharan Africa have the same problem. Crabtree summed it up this way: "We want to take action based on data, but the scale of the data problem made that insurmountable until AI was an opportunity."